`withRawResponse()` in the Anthropic Java SDK exposes the HTTP headers, status code and raw body of a Claude API response. It can prefix any HTTP method call. A message request made this way returns `HttpResponseFor<Message>`, whose `statusCode()` gives an `int` and whose `headers()` gives a `Headers` object.

```java
import com.anthropic.core.http.Headers;
import com.anthropic.core.http.HttpResponseFor;

MessageCreateParams params = MessageCreateParams.builder()
    .maxTokens(1024L)
    .addUserMessage("Hello, Claude")
    .model(Model.CLAUDE_OPUS_5_6)
    .build();

HttpResponseFor<Message> message = client.messages().withRawResponse().create(params);

int statusCode = message.statusCode();

Headers headers = message.headers();
```